**Quick sanity check: if Claude Models on Google Cloud (Google managed) answers my request normally, does that prove the user profile ID in the header is a real one of ours?**

No, it doesn't. The platform rejects a malformed ID with a `400`, but a successful response doesn't confirm that the ID matches one of the user profiles you created. Amazon Bedrock behaves the same way: it returns a `400` for a malformed ID on the requests that can carry one, and success there is no confirmation of a match. Don't use a working call as a lookup for whether an ID is valid. On both platforms, send only IDs of user profiles you created, and only from accounts and projects you linked.